**We keep cloning our Claude Managed Agents agent whenever a single job needs a different set of skills, and the copies are piling up. Is cloning really the only way?**

It stopped being necessary on June 30, 2026, when Claude Managed Agents added per-session overrides. In the session creation request (`POST /v1/sessions`), you could pass `agent` with `type: "agent_with_overrides"` and replace parts of the agent's configuration for that one session.

Five things could be replaced: the model, the system prompt, the tools, the MCP servers and the skills. The replacement applied to that single session only, and the agent itself was unchanged. For your case, keep one agent and override its skills on the sessions whose jobs need a different set.